**Q: I'm new to this. I need to analyze an investment portfolio and then present it to a committee. Which Claude skills do I use, and in what order?**

Use the Excel skill first and the PowerPoint skill second. That is the portfolio analysis workflow in the Claude Cookbook notebook "Claude Skills for financial applications", written in Python and configured for `claude-sonnet-5-5`.

In step one, Anthropic's `xlsx` skill builds a portfolio analytics workbook covering holdings, sector allocation and risk metrics. This workbook serves as the foundation for the investment recommendations.

In step two, Anthropic's `pptx` skill builds an investment committee presentation. It distills the findings into a concise, visual format for decision-makers, covering performance, allocation, risk and rebalancing recommendations. Each step is a separate request with its own prompt and its own skill selection.